**Feedback on the calculator's missing description**

The `calculator` tool in the Claude Cookbook "Tool evaluation" notebook (Python, September 10, 2025, agent loop set to `claude-sonnet-4-6`) drew criticism in the sample report for lacking a description of its capabilities and limitations. On the standard deviation task, the agent wrote in its Feedback that it would have helped to know in advance that `sum()`, `std()`, `round()`, `int()` and `math` library functions were unsupported. The evaluation prompt asks the agent to comment on tool descriptions as part of that feedback.